**`exp` and `nbf` on Claude Tag federated agent access tokens**

`exp` and `nbf` set the validity window of a token issued for Claude Tag's federated agent access. `exp` marks expiry, 10 minutes after the token is issued. `nbf` marks the start of validity, 15 seconds before issue. A gateway verifying these tokens should check `exp` and allow up to 60 seconds of clock skew. The gateway's own clock also has to be correct.